Messages sent, opens, replies, clicks and social connections, together with the people contacted or scheduled, make up the results of a FINNY campaign that a user can review inside Claude. Rates are broken down two ways, per channel and per step, and the results match the way they appear on the campaign page in FINNY. The FINNY connector, listed in the Claude marketplace, is what makes this review possible.